**Q: A very old snippet I found for Anthropic's PHP library catches "errors", yet everything newer talks about exceptions. Which naming should I follow?**

Follow the exception naming. Version 0.2.0 of the Anthropic PHP SDK (anthropic-sdk-php), released on 2025-08-27, renamed errors to exceptions, and the rename was marked as a breaking change. It came one day after version 0.1.0 (2025-08-26), so a snippet using the error naming needs updating for 0.2.0 or later.

One example of the newer naming is the `APIStatusException` class, which gained an error type field in version 0.9.0 on 2026-04-01.